Jonas runs the MCP Inspector in a setup where its secret store lives only in memory. He tries to save a server along with its API key, and the CLI refuses. Later he tries to give an entry a new name and gets refused again.

Both refusals are deliberate. When the MCP Inspector uses an in-memory secret store, a CLI catalog write that supplies `-e` values is refused, and so is a `--rename`. The catalog is the saved list of named servers, and its secrets go to the secret store, so in-memory secrets would be lost as soon as the run exits. These two commands are refused in that setup:

```bash
mcp-inspector --cli node build/index.js -e API_KEY=secret --method servers/add --server my-server
mcp-inspector --cli --method servers/edit --server my-server --rename my-renamed-server
```